**Saw a message starting with `OPERATOR STEERING:` in a cwc-long-running-agents session. Where's that from, and how is Claude meant to treat it?**

That prefix marks a message from a human, delivered through the steer hook in the Claude Code config of anthropics/cwc-long-running-agents. The config's README describes `.claude/hooks/steer.sh` as surfacing the content of `./STEER.md` to the agent once and then clearing it. The project's CLAUDE.md covers these messages under the heading "If you're told to stop" and instructs Claude to treat them as higher priority than its current plan.